**Why an older Plugin version may be classified differently**

Two Plugin versions with the same files, stored at different times, can carry different classifications in the Claude Enterprise Plugins API. Files that would be rated `privileged`, `remote` or `null` if stored today may appear as `contained` on an older version. Files that would now be `contained` or `remote` may appear as `privileged`, and some older versions are simply `null`. The reason is that the value is normally worked out once the version is stored, under the rules of that time. This applies to `reach`, the `BetaPlugin` field describing how far the served version reaches.